Time can pass between an agent's request for a custom tool and the moment your application is ready to execute it. If the Claude Managed Agents (beta) session is interrupted during that window, for instance, the request may no longer be open. Your application should leave it unexecuted, however its permission check came out. Such a request is a closed custom tool call, meaning one that closed before you ran it.